**Q: When I write decoded Zoom video into a locked 24-bit bitmap, each row is just width times three bytes, stored red, green, blue. Correct?**

The UI Integration Guide for Zoom Video SDK Windows, in the partner-built Zoom plugin of Anthropic's knowledge-work-plugins repository, does neither. It takes the row length from `BitmapData::Stride`, because the stride may include padding, and finds each pixel at `rgbPtr + y * stride + x * 3`, where `rgbPtr` points at the locked bitmap memory. The bytes go in BGR order, which is the bitmap's format, and each channel is clamped to 0–255.

```cpp
int stride = data->Stride;  // May include padding!
unsigned char* pixel = rgbPtr + y * stride + x * 3;
pixel[0] = (B < 0) ? 0 : (B > 255) ? 255 : B;
pixel[1] = (G < 0) ? 0 : (G > 255) ? 255 : G;
pixel[2] = (R < 0) ? 0 : (R > 255) ? 255 : R;
```